Generic replies are what a scientist tends to get from an AI that lacks context about their work, according to Claude Academy's course for life scientists. The remedy it teaches is to supply one's research, methods and goals and to make that information carry over from one session to the next. The course is AI Fluency for Scientists (beta), and the relevant section is titled "Give AI the context and goals it needs."